**Which timezone does Claude Tag use for "9am"?**

*"New here. I told Claude in Slack to post something every weekday at 9am and didn't say where. Whose 9am is that? The `!scheduled` list shows a different hour."*

When your message has no timezone, Claude Tag takes the one from your Slack profile. Under the hood, schedules run in UTC, and `@Claude !scheduled` displays them in UTC, which is why the hour can look different from what you typed. That command is the way to confirm the time Claude actually set. To avoid ambiguity, state the zone when you create the schedule:

```text
@Claude every weekday at 9am Pacific, post a summary of open threads in this channel.
```